Anthropic's Finance & Accounting plugin works best, according to its README, when it is connected to financial data sources through MCP (Model Context Protocol) servers. The servers are added to the `mcpServers` section of the `.mcp.json` file in the plugin directory. With ERP (enterprise resource planning) and data warehouse servers connected, the plugin can pull financial data automatically. Without them, users can paste data or upload files for analysis.